**Resend `permission_policy` in every update that includes the tool**

`permission_policy` does not carry over when a Claude Managed Agents update sends a custom tool without it. Updates replace `tools`, so the omission silently resets the tool to the default, `always_allow`. Include the policy each time the tool is sent:

```json
{
  "tools": [
    {
      "type": "custom",
      "name": "get_weather",
      "description": "Fetch current weather for a city.",
      "input_schema": {
        "type": "object",
        "properties": {
          "city": { "type": "string", "description": "City name" }
        },
        "required": ["city"]
      },
      "permission_policy": { "type": "auto" }
    }
  ]
}
```